An insurance company's platform engineer is preparing a service that labels claude.ai projects with cost centers. She has to file a request for credentials and plans to ask for read access now, then widen it once the service starts writing.

That plan fails for project tags, the beta Claude Enterprise feature for classifying usage and cost by project label. The project tag endpoints need an Enterprise Admin API key. The organization's primary owner creates it in claude.ai, in the organization that holds the projects. A scope, meaning a permission on the key, can't be added to an Admin API key later. Her request should therefore name every scope the service will need: `read:project_tags` for `GET` requests, `write:project_tags` for `POST` requests, and `read:analytics` if the service will get project IDs from the Analytics API.